Two moments on the clock can refresh the Claude Code status line, the script-driven bar at the bottom of the interface. One is the moment a rate-limit window resets, and the other is the moment a warm prompt cache expires. Claude Code goes by the JSON data most recently passed to your script and runs the script again once either time is reached. The window's time is called `resets_at`, and the cache's time is called `expires_at`.